Sanjay leaves a long refactoring job running on his office workstation and wants to pick up that session from another device. His setup, however, uses Claude through an address other than Anthropic's own API host. The Claude Code feature for reaching a running session from other devices is Remote Control, and when he tries it he gets:

```
Remote Control is only available when using Claude via api.anthropic.com
```

The message states a condition of the feature. Remote Control works only when Claude Code is using Claude via `api.anthropic.com`, and in any other case Claude Code shows this text, which it classes as an authentication error. Sanjay's next step is to check how his Claude Code reaches Claude. As long as that route is something other than `api.anthropic.com`, Remote Control stays unavailable to him.